**Questions developers ask about long-lived sessions for Claude's bash tool**

These answers concern `bash_20250124` in the Claude API, where Claude requests shell commands and the application runs them in a bash process that it owns.

*Why keep one process alive instead of starting a shell per command?*
Environment variables and the working directory have to carry over. If Claude sends `cd /tmp`, then `echo 'Hello' > test.txt`, then `cat test.txt`, the third command still runs in `/tmp` because all three share a session.

*How does the application know that a command has ended?*
A pipe to a live process never reports end-of-file, so the session prints a sentinel, a unique marker line, after each command and reads until it appears.

*What if the marker never appears?*
Then the session is blocked forever. A command that waits for input causes exactly this. Give every command a deadline; once it passes, stop the shell along with everything the command started, restart the session, and send Claude the timeout message as an error `tool_result`.

*Are timeouts the only failures to report?*
No. A `tool_result` with `"is_error": true` also suits a missing program (`bash: nonexistentcommand: command not found`) and a refused access (`bash: /root/sensitive-file: Permission denied`), alongside `Error: command did not finish within 30 seconds`.

*Can I see afterwards which command froze the session?*
Yes, provided that all commands pass through a single logging wrapper that writes the command first and the output only after completion. In Python the order is `logging.info("command=%r", command)`, then `session.execute_command(command)` (the session's method that runs the command), then `logging.info("output=%r", output[:200])`. A hung command never reaches the second record, but the first one exists.